A language school owner has hired a freelancer to put live classes on the school's website, and the teachers want to split each class into small conversation groups. The freelancer wonders whether anyone has written guidance on doing that with an embedded Zoom meeting.

The partner-built Zoom plugin in Anthropic's knowledge-work-plugins GitHub repository has a page for this. The plugin is a Claude plugin for planning, building and debugging Zoom integrations, and its Meeting SDK web references include one titled "Web Component View: Breakout Rooms (What's Possible)". That reference targets questions like "How do I create breakout rooms in Component View?"

The file sits at this path in the repository:

```
partner-built/zoom-plugin/skills/meeting-sdk/web/references/component-view-breakout-rooms.md
```

It covers the context to confirm first, the conditions that programmatic control often requires, related files to read, and a recommended pattern for answering.